**Feature support by inference provider**

Feature support on a self-hosted Claude Managed Agents server varies with the inference provider, meaning the service that the server sends model calls to. Some tools and some agent settings depend on that choice. Check feature support for a provider before you select it with `inference.provider`, whose values are `anthropic`, `bedrock`, `vertex`, `foundry` and `gateway`.